**New to Claude Managed Agents here. I went looking for a top-level credentials endpoint to add a secret and couldn't find one. Where do I send it?**

Credential endpoints sit underneath the vault that holds them. A vault is a store of credentials that Anthropic manages on your behalf, and each credential is one secret in it, so the vault's ID is part of the path:

```
POST /v1/vaults/{vault_id}/credentials
GET  /v1/vaults/{vault_id}/credentials
```

A POST to that path is CreateCredential, which adds your secret. A GET is ListCredentials, which lists the credentials in that vault. The Python and TypeScript SDKs mirror the nesting with `client.beta.vaults.credentials.create` and `client.beta.vaults.credentials.list`. Managed Agents is a beta, so direct HTTP calls need `anthropic-beta: managed-agents-2026-04-01`.